A clock difference of 30 seconds or more between the authorization server and the servers of a self-hosted Claude Managed Agents deployment fails one of the conditions for accepting the deployment's grants with Keycloak. So does a Keycloak URL that redirects or is not `https`. Before starting on the realm, the administrator also collects the scope names and exact URL of the MCP server, plus the key set file and issuer URL of the deployment.